A team supervisor expects his most senior chart reviewer to resist any AI tool, and he looks for an account of someone like her. Anthropic's Carta Healthcare case study has one, from a large multi-entity health system abstracting NSQIP cases. An experienced abstractor there was quite skeptical of AI and worried it would not meet her expectations. She met with Carta's product team, shared detailed feedback and worked closely with engineering to refine Lighthouse, Carta's Claude-powered abstraction platform. The case study says she now trusts it completely and uses it as a second set of eyes on complex cases, double-checking occurrences and catching subtle details like post-op medications. In her words, "Lighthouse doesn't replace my judgment, it enhances it."